A product analyst works in Claude Code with connectors to her team's services. Whenever a report had to go up or an attachment had to come down, she left the session and moved the file by hand in a browser.

Claude Code 2.1.354, released December 21, 2026, added both directions. Claude can send local files to connectors that support it, and it asks before the first file goes to each connector. It can also save files that connectors offer, placing them in `connector-downloads` under `~/.claude/projects`.

Sending and saving work in the terminal, VS Code and the desktop app, but not with `-p`, so a scripted `claude -p` run can't do either. On Team and Enterprise plans, an owner has to turn on File transfers first. The analyst is on a Team plan, so her first step is to ask the owner to enable it.